The CB Insights plugin for Claude lists 15 tools on its Claude marketplace page. Two have names starting with `api_`, namely `api_chatcbi` and `api_rag`. A third is `company_advanced_search`. The remaining 12 tools share a common naming pattern, since each of their names begins with the prefix `get_company_`.